A platform administrator at a software agency keeps an inventory of everything the developers add to Claude. For each add-on he notes whether any part of it acts at a set moment in Claude's work, apart from the commands people type. A developer has requested the PayPal plugin for Claude, listed in the plugin marketplace on claude.com.

The listing's "What's included" list ends with such an item. It is named `PreToolUse`, and its description reads "Runs before a tool call". The administrator enters that name and that timing in his inventory. He lists it separately from the plugin's other parts: the PayPal Sandbox connector, which connects to mcp.sandbox.paypal.com, the skills `paypal-best-practices` and `paypal-routing`, and the five slash commands `/doctor`, `/explain-error`, `/sandbox`, `/setup` and `/test-accounts`.